`scripts/evaluation.py`, the evaluation script in Anthropic's mcp-builder skill, can reach an MCP server over three transport types, selected with the `-t` flag: `stdio`, `sse` (Server-Sent Events) and `http` (Streamable HTTP). The choice determines who starts the server. With stdio, the script automatically launches and manages the MCP server process, and the server must not be run manually. With sse or http, the server must be started separately before the evaluation, and the script connects to the already-running server at the specified URL.